**Whenever I try out a new prompt or tool set in Claude Managed Agents, I update the agent, run a session and then change the agent back. Surely there's a better way?**

There is: override the fields when you create the session. In Claude Managed Agents (beta), the `agent` parameter on session create accepts an `agent_with_overrides` object, and the fields that you supply apply to that session alone. `type` and `id` are required. The optional fields are `version`, `model`, `system`, `tools`, `mcp_servers` and `skills`. A Python example that swaps the system prompt:

```python
agent={
    "type": "agent_with_overrides",
    "id": "agent_abc123",
    "system": "Reply with a numbered checklist.",
}
```

One warning about `model`: the agent's own `effort` is not carried over, so a `model` override without `effort` runs at that model's default effort level.